**Narration-suppressing system prompt lines**

Narration-suppressing lines are system prompt instructions that tell a model to stay quiet while working, for example:

```text
hold all findings for the final response
```

They arose because some earlier models gave frequent updates. Claude Fable 5.1 already writes fewer user-facing updates in long tool-calling turns than Claude Fable 5, so a prompt should be audited for such instructions. Remove them before adding anything that asks for more progress updates.